**Our build uses `npm ci --omit=optional` and the Claude Agent SDK has no binary. Why?**

*The platform is supported, so I expected the bundled Claude Code binary to be there. What's removing it?*

Your install flag is the cause. The TypeScript Claude Agent SDK, `@anthropic-ai/claude-agent-sdk`, installs its native Claude Code binary through npm optional dependencies. Any install that skips those dependencies, such as `npm ci --omit=optional`, gets no binary, even on a supported platform.

There are two ways to fix it:

1. Reinstall without skipping optional dependencies.
2. Install Claude Code natively and set `pathToClaudeCodeExecutable` to its path.

The second option suits a build that has to keep omitting optional dependencies.